Responses from the Claude Code Analytics API describe output, tool decisions and spending. Output is measured as sessions, lines of code added and removed, commits and pull requests. Tool decisions are acceptance and rejection rates for four Claude Code tools: Edit, MultiEdit, Write and NotebookEdit. Spending appears as token usage and costs broken down by Claude model, and those costs are estimates.